**Q: Shopify already had translation apps before Reversia came along. What was supposedly wrong with them?**

Anatole Rozan, co-founder of the Shopify translation platform Reversia, put it this way in Anthropic's case study: "The existing translation apps on Shopify had massive gaps." He named two of them: "The translations themselves were literal and low quality, and most apps capped the number of languages you could add."

The case study adds two more problems. Key content types such as metafields and metaobjects, which hold a Shopify store's structured data, often went untranslated entirely. Internal linking for search engine optimization (SEO) was broken or ignored. Merchants knew that international expansion was a growth lever, the case study says, but the tools weren't keeping up.